**"What does it carry?"**

"What does it carry?" is the second of the three questions that a Claude Enterprise administrator runs for a new Claude product, sitting between "Who gets it?" and "Does it move risk?". It asks whether the product brings its own settings or its own connectors. If so, the earlier decisions about settings and connectors have to be re-run for that product. The question also asks whether the product will require more specific grants.